**Does searching inside documents work for every firm that uses the MyCase plugin?**

It depends on the firm's MyCase plan. The 8am MyCase plugin connects Claude to MyCase, 8am's legal practice management software, and finding and reading case documents is among the things attorneys and staff can ask for. Two document features carry a plan condition, though. One is document text extraction, which pulls the text out of a file. The other is document content search, which searches what documents contain. The plugin's marketplace listing names both among its limitations and says they depend on the firm's MyCase plan, so a firm should check its own plan before relying on them.